# Decision guide: is `/login` the right response to a Claude Code sign-in message?

`/login` is the Claude Code command for signing in, and many error messages mention it. Running it immediately is not always correct, so work through these questions in order.

**1. Does the message mention `/status` or an unusable credential?**
For `Not logged in · Run /status for details`, `Run /status for details · API Error` or `no usable credential — see detail`, run `/status` first. The order matters because using `/login` to enter a different account replaces your Enterprise Admin Console sign-in.

**2. Are you in a cloud session, and does the message suggest a network issue?**
`Authentication error · This may be a temporary network issue` in a cloud session calls for sending the message again.

**3. Are you in agent view?**
When Claude Code's agent view shows `login required — run /login`, look at what follows. A known Claude Code error message after it takes priority, and you apply that message's fix. If no such message follows, run `/login`.

**4. Does the message say that the login expired, timed out or was refused?**
These authentication messages direct you to `/login`:

- `Login expired · Please run /login`
- `Login reached its time limit · Please run /login`
- `Claude login not accepted · Run /login, then try again`

**5. Does it name the Cloud gateway?**
Three messages belong to the Cloud gateway sign-in group. `Not signed in to the Cloud gateway — run /login.` names the command directly. `Managed settings on this machine configure a Cloud gateway sign-in; run interactive /login to authenticate.` specifies the interactive command. `Administrator policy requires a Cloud gateway sign-in on this machine` states the requirement and names administrator policy as its origin.